**Shrinking context without paying for inference**

Of the three context-engineering primitives on the Claude API, one needs no model work at all. Compaction has the model distill the conversation into a summary, and memory has the agent take notes in external storage. The third option only edits the message list mechanically, putting placeholder strings where old tool outputs were, so the operation carries no inference cost and comes out cheapest. That option is tool-result clearing.